**Q: I've edited video for years and I know cutting is only half the job. Does the Descript plugin for Claude handle finishing touches too, or just trims?**

It goes beyond trims. Under the heading "Polish the cut," the Descript plugin's listing says it can add titles, lower thirds, animated text, and b-roll. It can blur the background or replace it. It can also fix eye contact so that the speaker looks directly into the camera. Underlord, Descript's AI editor, makes these changes in a Descript project, which you can open to finish by hand.